**Searching and fetching MSCI index data from Claude**

For index data, MSCI lists three search tools, two fetch tools and one dashboard tool that Claude can be given. The search tools are `search_index_indexes`, `search_index_datapoints` and `search_index_securities`. The fetch tools are `fetch_index_data` and `fetch_index_timeseries`, and the dashboard tool is `get_index_dashboard`. These six are part of the 24 tools in the MSCI Connector, which MSCI describes as giving entitlement-based access.